The maintainer of an open-source weather widget wants a Claude agent to update icons in both the web and mobile codebases, following a style sheet, and then hand back a summary. So far she copies file contents into messages and copies answers back out.

Claude Managed Agents covers both directions. For the style sheet, it supports file upload, mount paths (the location where a file appears for the agent) and session resources. For the summary, she can list and download session outputs. For the code, there is a `github_repository` resource. It supports multi-repo mounting, so the web and mobile repositories can be mounted together, and it supports token rotation for when she replaces the GitHub access token.